# Review Notes: A Default Permission Mode for Claude Desktop's Code Tab

A teammate proposed this `~/.claude/settings.json` so that Claude Code sessions in Claude Desktop offer `dontAsk` mode:

```json
{
  "permissions": {
    "defaultMode": "dontAsk"
  }
}
```

**Scope.** `permissions.defaultMode` sets the permission mode for new local sessions. In this file, the value makes the mode selector list `dontAsk` for a local session only. To list it for new local, SSH, or WSL sessions, set the key in server-managed settings or the computer's managed settings. On Windows, keep WSL sessions on before adding a managed settings file.

**Versions.** `dontAsk` needs Claude Desktop v18.57950.0 or later in a WSL session, and v5.11492.0 or later with a third-party provider.

**Precedence.** A mode chosen in a local session is remembered for that folder and beats a `defaultMode` in the project's `.claude/` settings, with Plan as the exception because it lasts one session. A value in this user file or in managed settings can still decide how a new local session starts, so check the mode before the first message.

**The alternative raised in discussion.** Someone suggested Bypass permissions (`bypassPermissions`), which matches `--dangerously-skip-permissions` and skips most permission prompts. Use it only in sandboxed containers or VMs. It doesn't remove every check: actions no mode auto-approves and desktop actions such as deleting a session can still be stopped, while archiving a session goes through. Pro, Max, and Ultra users must enable "Allow bypass permissions mode" in **Settings > Code** or **Settings > Claude Code**. On Team and Enterprise plans, organization policy decides.